**A long action list that changes nothing**

Twelve bucket-level actions in one statement make a developer at a camping-gear retailer wonder whether the test for a Claude-based packing-list helper could alter bucket settings.

The statement is `ReadBucketConfiguration`, held by `anthropic-efs-${RoleDigest}-verify`. Enterprise Frontier Safeguards (EFS) on Claude Platform uses that role for "Test setup" and later checks of a customer-held Amazon S3 bucket. Every action in the statement is a read, among them `s3:GetBucketLocation`, `s3:GetBucketOwnershipControls`, `s3:GetBucketObjectLockConfiguration`, `s3:GetBucketRequestPayment`, `s3:GetReplicationConfiguration`, `s3:GetMetricsConfiguration` and `s3:GetInventoryConfiguration`. Two more read-only statements, `ReadBucketTags` and `ReadIntelligentTieringConfiguration`, cover tags and tiering.

The role's `s3:ListBucket` grant reaches only `inventory/*` and `safeguards-data/inventory/*`. It does write, read and delete test objects, under `verify/*` and `safeguards-data/verify/*`.